An organization that wants only one group or one organizational unit to have the Claude sidebar in Google Docs, Sheets, and Slides, or wants the whole domain to have it, sets that scope on the Google side. The controls are Marketplace allowlisting and admin install, and taking the extension away from every user means uninstalling it in the Admin console. All of these decisions about Claude for Google Workspace, which is in beta, belong to the Google Workspace admin.